The format requirement of Claude's PDF support is brief: any standard PDF works, provided it carries no password and no encryption. A developer sending documents through the Messages API in a `document` content block should therefore confirm that each file is unprotected. A password-protected or encrypted PDF does not meet the requirement.